**Isn't tracing all or nothing?**

*Assumption check:* I believed that once OpenTelemetry is set up in a Java process, every Anthropic SDK client in it gets traced. I'd like to run an experiment with a traced client and an untraced one side by side. Do I need separate JVMs?

One JVM is enough. The Anthropic Java SDK switches OpenTelemetry off per client, by passing `false` to `openTelemetry(...)` on that client's builder. An untraced client can therefore live beside a traced one:

```java
var client = AnthropicOkHttpClient.fromEnv();
var quietClient = AnthropicOkHttpClient.builder().fromEnv().openTelemetry(false).build();
```

Send the Claude API calls you want traced through `client` and the others through `quietClient`. For the traced side, register the tracer provider before its first call.